**Q: Where do the guidelines end up after Brand Voice discovery, and when are they written?**

In the discovery workflow of the Brand Voice plugin for Claude Cowork, brand voice guidelines are saved to a file in the user's working folder:

```
.claude/brand-voice-guidelines.md
```

The save depends on approval. Save is the last of the four stages that the discover-brand skill has Claude describe up front, following Search, Analyze and Generate guidelines, and it happens once the user approves the guidelines. The skill's orientation message puts it this way: "Nothing is written until that step."